`CLAUDE_AX_SCREEN_READER` is an environment variable that, when set to `1`, enables Claude Code's screen reader mode (plain, linear text in place of the visual terminal interface) for sessions started from the shell where it is set.

In Bash or Zsh:

```bash
export CLAUDE_AX_SCREEN_READER=1
```

In PowerShell:

```powershell
$env:CLAUDE_AX_SCREEN_READER = "1"
```

Adding the line to the shell profile keeps the variable in place for future shells.